**Q: I always took a cost pass to be just the code changes. Is there more to hand over after optimizing Claude API spend?**

There are two deliverables, and the changes are the second. The first from a Claude API cost-optimization pass is the cost profile and plan, which brings four things together:

- the starting assumptions: scope, quality bar and baseline
- the token profile
- the levers chosen, each with the measured expectation it carries
- the levers deliberately skipped, with the reasons

A lever is one way of cutting cost, such as prompt caching or lower `effort`. Recording the skipped ones keeps the next person from re-arguing them. The second deliverable, the changes, holds one diff per lever, either applied and measured or left as a proposal.